A communications officer opens Claude Desktop to reuse a press statement she drafted with Claude last week and finds she can't open that conversation. She also has nowhere to ask a quick question. Her agency uses Claude for Government, and an administrator changed some switches the day before.

The switch to check is **Chat in Claude Desktop**, under **Product availability** on the **Config** page in the admin portal. It is on by default and lets members chat with Claude for quick questions and drafting. Without Chat, members cannot open their existing chats, which matches her symptom. A tenant administrator or organization owner can turn it back on.

One exception applies. From November 10, 2026, turning Chat off has no effect for members whose settings give them Cowork, the feature for longer tasks, on Claude Desktop 4.29.0 or later.